`roles/claude.viewer`, `roles/claude.user` and `roles/claude.admin` are the three predefined IAM roles of Claude Models on Google Cloud (Anthropic managed). Their display names are Claude Viewer, Claude User and Claude Admin, in that order. Each role bundles permissions, and the bundles nest: User contains all that Viewer has, and Admin contains all that User has.